**We're putting Claude behind a live chat widget, and my manager wants one number that captures whether it "feels snappy." What should I be measuring?**

Time to first token (TTFT) fits that request. It is the time from the model receiving a prompt to generating the first token, or smallest unit of text, in its output, and it is an important indicator of responsiveness. The metric matters most in interactive applications, chatbots, and real-time systems, since users there expect quick initial feedback. Your chat widget is exactly that kind of product. When TTFT is lower, the response starts sooner, and the experience is more seamless and engaging for the person waiting on the other end.